`skills` is an array in the example response of Get Agent (Amazon Bedrock), the beta Claude API endpoint that retrieves a Managed Agents agent with `GET /anthropic/v1/agents/{agent_id}`. The example contains one entry. Its `type` is `sandbox_path`, and its `path` is `/workspace/skills`:

```json
"skills": [
  {
    "path": "/workspace/skills",
    "type": "sandbox_path"
  }
]
```